**How to summarize several related documents in Python with Claude**

These steps follow the meta-summarization example in the Claude Cookbook guide "Summarization with Claude" (August 7, 2024). Meta-summarization summarizes chunks of text one at a time and then merges the results. In the code, `client` is a Claude client, `get_text` is the guide's helper that returns the reply text, and `guided_sublease_summary` is its function that summarizes a sublease under six headed sections.

**Step 1: join the documents** into one string and hand it to the function.

```python
text = document1 + document2 + document3
long_summary = summarize_long_document(text)
```

**Step 2: chunk and summarize.**

```python
def chunk_text(text, chunk_size=2000):
    return [text[i : i + chunk_size] for i in range(0, len(text), chunk_size)]

def summarize_long_document(text, max_tokens=8192):
    chunks = chunk_text(text)
    chunk_summaries = [
        guided_sublease_summary(chunk, model="claude-haiku-5-5", max_tokens=max_tokens)
        for chunk in chunks
    ]
```

You may replace the per-chunk function with `basic_summarize` or another summarizer.

**Step 3: build `final_summary_prompt`.** Insert the partial results with `"".join(chunk_summaries)`. Tell Claude that they are chunked summaries of multiple related documents, that they come from truthful sources, and that it should combine them into a coherent overall summary. Ask for the whole answer inside `<summary></summary>` tags.

**Step 4: make the final call**, still inside `summarize_long_document`.

```python
    response = client.messages.create(
        model="claude-sonnet-5-5",
        max_tokens=max_tokens,
        system="You are a legal expert that summarizes notes on one document.",
        messages=[{"role": "user", "content": final_summary_prompt}],
        stop_sequences=["</summary>"],
    )
    return get_text(response).split("<summary>", 1)[-1].strip()
```

The stop sequence trims the closing tag. The `split` call discards the opening tag and anything before it, so the function returns only the summary text.